The effort parameter does not depend on thinking. It applies to every output token Claude produces, so it takes effect on requests with thinking active and on requests without it. When thinking is active, the thinking tokens fall under effort as well. On Claude models where adaptive thinking is available, effort is the recommended way to control how deeply the model thinks.